**`total_cost_usd` and `modelUsage` as running totals (Claude Agent SDK, streaming input mode)**

`total_cost_usd` and `modelUsage` (named `model_usage` in Python) are cumulative in the Claude Agent SDK's streaming input mode, where one `query()` call holds multiple user turns and each turn emits a result message. Every result reports the whole call's total so far, together with any spend restored because the call resumed a session. When the app never sends `/clear`, `/reset`, or `/new`, the latest result holds the call totals and the results shouldn't be summed. The cost figures are client-side estimates, not authoritative billing data.